The technical lead of a small game studio keeps redoing changes because her AI coding assistant starts editing before anyone has agreed on an approach. Anthropic's guide to CLAUDE.md files for Claude Code (November 25, 2025) describes this problem. When Claude jumps straight into code changes without planning, the guide says, the result is rework: Claude might implement something that misses requirements, pick the wrong architectural approach, or break functionality that already worked.

The remedy it advises is to write standard workflows into CLAUDE.md, the repository file that becomes part of Claude's system prompt, so that each conversation starts with them loaded. She would define a workflow for each type of task that her studio handles, with the aim the guide states: Claude should think before acting.